One tool, and no more, appears in the Claude marketplace listing for the AWS Web Search plugin, which supplies Claude with current web information using Web Search on Amazon Bedrock AgentCore. Its identifier joins a lowercase, hyphenated first part to `WebSearch` with three underscores, giving the full name `amazon-web-search___WebSearch`.